Questions about reporting lines ("who reports to whom?") and about an employee's job history are two things Claude can answer once it is linked to a company's HR data. The link comes from the BambooHR listing in the Claude marketplace, which names both abilities among the things Claude can do after BambooHR is connected.